Halfway through a long drafting session, a clinical operations manager wants to know how far along the work is, whether anything will be redone, and if he has time for a meeting before it ends. He is running the Full Protocol mode of the clinical-trial-protocol-skill, part of the anthropics/life-sciences repository, which generates trial protocols for devices or drugs.

The workflow runs Steps 0 through 5 in order. Before each one, the skill checks the saved metadata and skips any step already marked complete. It also reports overall progress, together with an estimated remaining time. The two messages look like this, with the step number or count in place of `[X]`:

```
✓ Step [X] already complete
Progress: [X/6] steps complete
```

Because numbering starts at 0, the total is six steps.